An internal gateway at a logistics company routes requests from many teams to several Claude models. Its maintainer keeps a hand-written configuration file recording what each model can do and how much it can accept. When Claude Opus 5.6 was released on December 21, 2026, she typed in a 1M-token context window and a 128K-token maximum output for `claude-opus-5-6`, and she expects to repeat the chore at every launch.

Claude Platform has a Models API for this job. It lets a program query a Claude model's limits and capabilities from code, which means the gateway can ask the platform for this information and the maintainer can stop copying it by hand. The place to learn the request and response format is the reference for listing models:

https://platform.claude.com/docs/en/api/models/list